**Q: I cite filings all day and need page numbers. Am I right that the Ex Parte connector for Claude gives page references when it reads a document?**

Yes. The Ex Parte connector, built for Ex Parte Enterprise users researching U.S. patent litigation, lets you get source documents in Claude and read passages with page references. For scanned material, you can inspect scanned-page images where they are supported. When source text runs long, you can continue it in sections. All of this is subject to record permissions and document availability, so whether you can read a particular filing depends on your permissions for that record and on the document being available.